Which Claude models can reason between tool calls? Fable offers `claude-fable-5-2`, `claude-fable-5-1`, and `claude-fable-5`. Mythos offers `claude-mythos-5-2`, `claude-mythos-5-1`, `claude-mythos-5`, and `claude-mythos-preview`. For Opus there are `claude-opus-5-6`, `claude-opus-5-5`, `claude-opus-5`, `claude-opus-4-8`, `claude-opus-4-7`, `claude-opus-4-6`, and `claude-opus-4-5-20251101`. Sonnet has `claude-sonnet-5-6`, `claude-sonnet-5-5`, `claude-sonnet-5`, and `claude-sonnet-4-6`, and Haiku has `claude-haiku-5-5` and `claude-haiku-4-5-20251001`. All twenty support interleaved thinking, though Claude Opus 4.5 and Claude Haiku 4.5 require deprecated extended thinking and a beta.